A contractor named Tomasz has finished building a chatbot for a furniture retailer, and the retailer's IT lead, Hana, wants the credential he used to be shut off permanently. Nobody will need it again.

Hana's tool is Revoke API Key in Anthropic's beta Organization API. It turns an API key off for good:

```
POST /v1/organizations/api_keys/{api_key_id}/revoke
```

She should confirm the `api_key_id` before sending the request, because revoking can't be undone. That is the difference from Disable API Key, `POST /v1/organizations/api_keys/{api_key_id}/disable`, which only turns a key off until it's enabled again. Had there been a chance of Tomasz returning to use the same key, disabling would have left that option open. Since the work is over, revoking is the permanent choice.